**`stop_reason` decides whether an eager tool call may run**

`stop_reason` is the Claude API response field that says why generation ended. For tools with `eager_input_streaming`, whose input streams without server validation, exactly one value permits execution:

```python
stop_reason == "tool_use"
```

Every other value means a `tool_use` block may have been interrupted partway through its input. Such a fragment usually still parses into a valid partial object, so the parser will not reveal the cut and this comparison is what catches it.